**Two names for one npm-based MCP server**

An npm-distributed Model Context Protocol (MCP) server carries two different names in the MCP Registry, which is currently in preview. One is the server name, for example `io.github.username/email-integration-mcp`, which goes in the top-level `name` of `server.json`. The other is the name of the package on npm, for example `@username/email-integration-mcp`. That second name belongs in the `identifier` field of the package entry, shown here with its sibling fields:

```json
{"registryType": "npm", "identifier": "@username/email-integration-mcp", "version": "1.0.0", "transport": {"type": "stdio"}}
```